The "Cowork" option in the bottom left corner of the message box starts a Claude Cowork session on desktop, web, and mobile. Select it, then describe the task. Selecting "Chat" goes back to a regular conversation. On web, the message box is in the "Home" tab at claude.ai, and on mobile it is in Claude for iOS or Claude for Android. If the desktop or mobile app shows no such option, update to the latest version. Accounts with the new Claude experience, which combines chat and Cowork, have no "Cowork" option to select.